Every month a finance analyst at a manufacturing firm makes about thirty daily requests for Claude project activity and adds the columns up. The message totals come out right, but someone who used a project on twenty days is counted as twenty users.

The fix is rollup mode on the Claude API's beta Get Chat Project Usage endpoint (Claude Enterprise plan, `read:analytics` scope). Sending `starting_date` instead of `date` turns it on. The value is the inclusive first day, a UTC date in YYYY-MM-DD format, no earlier than 2026-01-01. The response has one row per entity aggregated over the whole range. Counters that can be added are summed across days, while a distinct count is never summed where summing could double-count.

```bash
curl "https://api.anthropic.com/v1/organizations/analytics/apps/chat/projects?starting_date=2026-03-01&ending_date=2026-04-01" \
    -H 'anthropic-version: 2026-10-21' \
    -H "Authorization: Bearer $ANTHROPIC_API_KEY"
```